**Q: The RelayOrb plugin for Claude is just a connector to their server and nothing else, right?**

No, the RelayOrb plugin includes two things. The first is a connector named Relayorb, with a capital R, which connects to `mcp.relayorb.com`. The second is a separate component named relayorb, all in lowercase, which the marketplace listing describes as being for setup and diagnostic work with RelayOrb, including model routes and spending limits. Because the two names differ only in capitalization, they are easy to confuse. In the "What's included" list on the plugin's Claude marketplace page, Relayorb is the entry that names the server address, and relayorb is the other entry.